Two layers of functions deliver custom AWS credentials to the Anthropic SDK for AWS Bedrock (`@anthropic-ai/bedrock-sdk`, TypeScript and JavaScript) in non-Node environments like Vercel Edge Runtime. The inner one, the credential provider, returns the keys. The outer one is async and returns the provider function.

```js
import { AnthropicBedrock } from '@anthropic-ai/bedrock-sdk';

const customCredentialProvider = async () => {
  return {
    accessKeyId: 'your-aws-access-key-id',
    secretAccessKey: 'your-aws-secret-access-key',
  };
};

const client = new AnthropicBedrock({
  awsRegion: 'us-east-1',
  providerChainResolver: async () => {
    return customCredentialProvider;
  },
});
```

Here the AWS region `us-east-1` goes in the `awsRegion` option of `AnthropicBedrock`, and the outer function is the value of `providerChainResolver`.